Reviving a text-extraction script written for a third-generation Haiku means changing its model ID, because neither of those Haiku releases is available on the Claude API anymore. It makes no difference whether the script named Claude Haiku 3 or Claude Haiku 3.5: each is retired, and one model is suggested in place of both. That replacement is the current Haiku rather than the previous-generation Claude Haiku 4.5, so the ID to move to is `claude-haiku-5-5`, which selects Claude Haiku 5.5.